Retirement schedules for Claude models depend on who operates the platform, and partner-operated platforms set their own. On Anthropic-operated platforms, the status of Claude Opus 4.5 is deprecated and the status of Claude Sonnet 4.5 is retired. A developer leaving either model should check whether any request ends `messages` with an `assistant` message. That pattern is a prefill, and the recommended replacements for Opus 4.5 and Sonnet 4.5 reject it.